**Where does the Terraform provider look for its Claude Tag credential?**

*Question from a CI maintainer:* I assumed the key gets pasted into my `.tf` files beside the org details. How does Anthropic's provider actually authenticate for Claude Tag?

*Answer:* The provider picks the key up from the `ANTHROPIC_API_KEY` environment variable, so set that in the environment where Terraform runs. It must be an Enterprise Admin API key carrying the `read:claude_tag` scope, with `write:claude_tag` added for applying changes.

What does belong in the provider block is `organization_id`, set to the ID of your Claude Enterprise organization. Beyond those two items, you must also satisfy the Claude Tag API's own prerequisites. That API is a beta, and only Claude Enterprise organizations have access to it.